Savings of roughly 20–25 percent appeared in Anthropic's tests when Claude Opus 5.6 worked on tasks involving long commands. The change behind them was moving from the prompt cache's default 5 minutes to the 1-hour cache duration. That figure applies to long-command tasks, and writing to the longer cache carries a higher price, so the workload should decide which duration to use.